The /draft-response skill of Anthropic's customer-support plugin tells Claude to run quality checks before presenting a draft reply to the user. Among them, the tone must match the situation and the relationship, and the draft must make no commitments beyond what is authorized. It must leave out product roadmap details that shouldn't be shared externally. References to previous conversations must be accurate, and next steps and ownership must be clear.